**Q: Our parser for the Claude Messages API treats `toolset_name` as mandatory on every generic tool use block. That's safe, isn't it?**

It isn't. On the generic `ToolUseBlock`, `toolset_name` is optional and can be `null`. It gives the toolset family when the tool_use belongs to a toolset member. When it holds a string, that string is 1 to 64 characters long and matches `^[a-zA-Z0-9_-]+$`.

The block's other fields are `type`, which is `"tool_use"`, an `id` string, an `input` map, a `name` of at least one character, and a `caller` that defaults to `{"type":"direct"}`. This block, with a placeholder `id` and `name`, omits `toolset_name`:

```json
{
  "type": "tool_use",
  "id": "example_id",
  "caller": {"type": "direct"},
  "input": {},
  "name": "example_tool"
}
```